Dmitri wants his gateway to recognize trace deliveries from the Claude API, so he tries to register a custom `user-agent` header. The request is rejected. He then tries `x-forwarded-for`, and after that `x_forwarded_for` with underscores, and both fail too.

All three are reserved. A telemetry destination, the OpenTelemetry endpoint created with `POST /v1/organizations/telemetry_destinations`, takes a `headers` map that is sent with every delivery, but the Claude API rejects reserved names. Examples are `host`, `cookie`, `user-agent`, and any name that starts with `content-`, `proxy-`, `x-forwarded-` or `anthropic-`. The underscore spelling doesn't get through because, for this check, `_` in a name counts as `-`.

Dmitri needs a name outside the reserved set. His gateway can identify deliveries by an authentication header, the typical use of the map:

```json
{"headers": {"authorization": "<collector token>"}}
```